`setup` is the skill in the Monta plugin for Claude that connects Claude to the Monta API and verifies the connection. It is meant for several moments: when a user installs the Monta plugin, when they run `/monta:setup`, when they ask how to get Monta API credentials, or when the Monta tools are missing.